**Upload fails with "already exists" or "cannot reuse"**

When uploading a custom skill for Claude fails and the error text includes "already exists" or "cannot reuse", another skill already has the name you chose. Re-running the Claude Cookbook's October 15, 2025 custom skills notebook can cause this, since skills from a previous session may remain. Either delete the old skill first, bearing in mind that deletion also removes all of its versions, or upload under a unique name, for example by adding a timestamp or version number. The parameter to change is `display_name`. In the Anthropic Python SDK, deletion looks like this:

```python
client.skills.delete(skill_id)
```